`ThinkingConfigAdaptive` and `OutputConfig.Effort` are meant to be combined in the Claude API Java SDK for cost-quality control. The first selects adaptive thinking, recommended for Claude 4.6+ models, in which Claude decides when and how much to think. The second names an effort level from `LOW`, `MEDIUM`, `HIGH`, `XHIGH` and `MAX`. Both calls chain on one `MessageCreateParams` builder:

```java
.thinking(ThinkingConfigAdaptive.builder().build())
.outputConfig(OutputConfig.builder().effort(OutputConfig.Effort.HIGH).build())
```